An IT administrator, Ravi, is helping a colleague whose Claude Code memory use stays high. The colleague ran the memory-capture command as asked, then searched the project folder for output and found nothing.

The command, `/heapdump`, writes to `~/Desktop`. If that folder doesn't exist on the machine, it writes to the user's home directory instead. Ravi tells the colleague to check those locations for two files named after the session ID:

```
<session-id>.heapsnapshot
<session-id>-diagnostics.json
```

The first is a JavaScript heap snapshot. The second is a memory breakdown. Ravi is careful about which one he asks for: the `.heapsnapshot` file must not be shared, since it includes names from the user's data, such as file names. The `-diagnostics.json` file holds statistics with no conversation content or credentials, and it is the only one to attach to a bug report.